**Q: I assumed artifacts in Claude were just for little code demos. Can I make real work stuff with them, like slides?**

Yes. An artifact is a piece of work that Claude builds for you from a chat, and it covers far more than demos. In Claude you can create and share documents, slide decks, designs, animations, and even dashboards that update on their own. You start in the conversation by telling Claude what you need, and you can share the result from there.

One condition applies: what you can make and what you can share depend on your Claude plan. Before you promise your team a self-updating dashboard or a shared deck, check what your plan includes.